To guess how large a prompt is, an engineer at a subtitle-translation studio divides its character count by a fixed number inside his Go pipeline. He doesn't trust the guess for scripts in different languages and wants a real figure from the API.

`client.Messages.CountTokens` in the Anthropic Go SDK (anthropic-sdk-go) is the method for counting tokens. It sends POST /v1/messages/count_tokens and returns `(*anthropic.MessageTokensCount, error)`. Although it sits on the same `client.Messages` service as `New`, it has its own parameter type: it accepts `anthropic.MessageCountTokensParams`, whereas `client.Messages.New` accepts `anthropic.MessageNewParams`. The first argument is a `context.Context`.

```go
var params anthropic.MessageCountTokensParams
// fill in params

count, err := client.Messages.CountTokens(ctx, params)
if err != nil {
	return err
}
// count is *anthropic.MessageTokensCount
```